`BetaMessageNewParams` and `MaxIterations` are set side by side in `anthropic.BetaToolRunnerParams`, the struct that configures the streaming tool runner (beta) in the Claude API Go SDK. The first field receives the request params, a value of type `BetaMessageNewParams`. `MaxIterations` belongs to the outer struct, next to the request, and is `5` in this example. The runner builds each streamed message and runs its tool calls.

```go
anthropic.BetaToolRunnerParams{BetaMessageNewParams: params, MaxIterations: 5}
```